Credits and an activity feed each give their name to a tool in a lead-finding and outreach plugin for Claude. One tool is `get_credits`, and the other is `get_activity_feed`. Both are on the tool list for Seamless, the Seamless.ai plugin that the Claude marketplace on claude.com presents with the tagline "Find leads and automate outreach".